A firm that wants to teach Claude a repeatable workflow can write it in Markdown without any code, or add executable scripts for a more advanced version. The result is uploaded through the API, through Claude Code, or through the customize tab of Claude.ai settings, available on web and desktop. For creating PowerPoint, Excel, Word and PDF files, Anthropic has already pre-built such workflows. Both the custom and the pre-built kinds are called skills.